Content scanning can keep a plugin version away from members of a Claude Enterprise organization, yet an admin can still look inside it. The Plugins API hands over the version's files whatever the scan found, as the stored zip with the content type `application/zip`. An Enterprise Admin API key holding `read:plugins` is enough. The request names the plugin and a version ID and goes to `GET /v1/organizations/plugins/{plugin_id}/versions/{version}/content`.